Several colleagues ask the same question in the same week, each to a separate AI, and the replies stack up without necessarily matching. One shared agent answering a single time, in view of the whole team, would avoid the repeats. Claude Academy's lesson "Why multiplayer AI matters" presents this kind of duplicated work as a drawback of single-player AI, its term for teammates using AI individually instead of in a shared space.